A Design System artifact is the page on claude.ai that Claude Code's `/design-sync` command publishes from a React design system's repository. After a sync, that page is read-only, so you cannot alter the design system there. Changes are made in the repository: edit the code, then publish the update with another run at the Claude Code prompt.

```text
/design-sync
```